Anthropic's Prompt Engineering Interactive Tutorial, a course on prompting Claude that is no longer maintained, lists four things learners should be able to do once they finish. They can master the basic structure of a good prompt. They can recognize common failure modes and learn the "80/20" techniques to address them. They can understand Claude's strengths and weaknesses, and they can build strong prompts from scratch for common use cases.